A freelance developer hired to improve a nonprofit's document assistant changed three things at once last time and could not tell which one helped. This time he wants an order of work where every improvement is measured against a starting point.

The Claude Cookbook guide "Enhancing RAG with contextual retrieval," published September 13, 2024, is laid out in just such stages for a Retrieval Augmented Generation (RAG) system with Claude. It first sets up a basic retrieval pipeline as a performance baseline. Next it explains and implements Contextual Embeddings, which add context to each chunk before embedding, and shows how prompt caching makes them practical in production. The third stage is Contextual BM25, a hybrid search that uses the same context with BM25 search. Reranking comes last. The Python notebook works through these stages on a knowledge base of 9 codebases.